Gareth automates IT chores for his company's Anthropic organization with Ruby scripts. His backlog has four items: configure where telemetry is sent, change a workspace's rate limits, end members' sessions on all their devices, and stop fetching every workspace just to find three of them.

The Anthropic Ruby SDK added support for each one. Version 1.79.0 (2026-10-14) added telemetry destinations to the Admin API, plus an endpoint for testing a telemetry destination. Version 1.81.0 (2026-10-20) added workspace rate-limit updates to the Admin API. Version 2.6.0 (2026-11-05) added support for signing organization members out everywhere.

For the workspace lookup, list workspaces gained an `ids` filter in 2.5.0 (2026-11-04), after gaining an `include_default` parameter in 1.77.0 (2026-10-07). Gareth can pass the three workspace IDs through `ids`. Version 2.6.0 or later covers his whole backlog.